**Dollar amounts in the Spend limit bar**

The **Spend limit** bar in Claude Code's `/usage` can show money as well as a percentage. With v2.1.284 or later on both the developer's machine and the Claude apps gateway server, it displays the developer's estimated spend and their cap in US dollars:

```text
$271.40 / $500.00 spent this month
```

Under the same version requirement, the input to the status line script receives those amounts along with the cap's period.